**When a low-confidence mark comes off**

Passing human review is not enough to clear a low-confidence annotation from a mined playbook row in Anthropic's oncall-kit. The row stays flagged until production confirms it repeatedly. At the review itself, a person goes through each failure class and corrects, deletes or confirms it, working from the draft markdown files and a table giving each class's incident count and confidence. Claude posts these after the verifiable header at the Phase 1 (Mine) gate of the `oncall-setup` skill.